# Code review: reading the response of a Claude API credential deletion

**Change under review:** a shell script calls the Claude API's beta Delete a Credential endpoint, which removes a credential from a vault. It saves the JSON response to `response.json` and prints the ID of the removed credential with `jq`:

```bash
jq -r '.id' response.json
```

**Comment 1 (change requested).** The response is a `BetaManagedAgentsDeletedCredential` object, the confirmation that the endpoint returns for a deleted credential. It carries `type`, `vault_credential_id` and `id`. This line reads `id`, which is deprecated, and the replacement is `vault_credential_id`:

```bash
jq -r '.vault_credential_id' response.json
```

**Author's reply.** Will the printed value change after the switch?

**Comment 2.** It will not. The deprecated `id` always has the same value as `vault_credential_id`, so the script's output stays identical. The field is a string with the unique ID of the deleted credential, in the form `vcrd_...`, for example `vcrd_011CZkZEMt8gZan2iYPQfSkw`.

**Comment 3 (suggestion).** The script could also check that the saved file is a deletion confirmation before it prints anything. In this object `type` is `"vault_credential_deleted"`, so one expression covers both steps:

```bash
jq -r 'select(.type == "vault_credential_deleted") | .vault_credential_id' response.json
```

**Resolution.** The author adopted the version from comment 3, and the script no longer refers to `id`.